Aiko administers laptops at a remote branch office, where reaching some websites takes longer than ten seconds just to connect. Developers there report that Claude Code gives up on those pages early, and they have been pasting the text in by hand.

WebFetch, the Claude Code tool that downloads pages, has a 10-second connection limit. On Claude Code v2.1.359 or later, setting a value for the environment variable `CLAUDE_CODE_WEBFETCH_SILENCE_MS` removes that limit. The variable's main job is to set the maximum milliseconds WebFetch waits with no data, and it defaults to `30000` on v2.1.336 or later. Aiko can add it to each user's `~/.claude/settings.json`:

```json
{
  "env": {
    "CLAUDE_CODE_WEBFETCH_SILENCE_MS": "45000"
  }
}
```

The wait for data stays bounded: even with `0` or a value above `60000`, a fetch can still time out after 60 seconds with no data.